Signing an MCP tunnel server certificate on OpenSSL 1.1.x rules out `-copy_extensions`, since that option is limited to OpenSSL 3.0+. The certificate must also carry an `AuthorityKeyIdentifier`, because Anthropic's tunnel proxy, mcp-proxy, requires one. Supplying the extensions from a file, here `data/tls.ext`, solves both problems. For these reasons the mcp-tunnels plugin's `/create-docker-mcp-tunnel` command passes `-extfile data/tls.ext` to `openssl x509 -req`.